**Writing a parser for the Claude API's Workspace member list. Does it come back as a bare JSON array?**

It returns an object, and the members sit inside it. The response from List Workspace Members (`GET /v1/organizations/workspaces/{workspace_id}/members`, a beta organization endpoint of the Claude API) carries four top-level fields. `data` is the array of members, each one a `BetaWorkspaceMember` object. The other three, `first_id`, `has_more` and `last_id`, support pagination. A sample 200 response looks like this:

```json
{
  "data": [
    {
      "type": "workspace_member",
      "user_id": "user_01WxYzAbCdEfGhJkMnPqRsTu",
      "workspace_id": "wrkspc_01AbCdEfGhJkLmNpQrStUvWx",
      "workspace_role": "workspace_admin"
    }
  ],
  "first_id": "first_id",
  "has_more": true,
  "last_id": "last_id"
}
```

Point your parser at `data` to iterate over the members.